A custom tool named `wait` isn't the wait tool of async tools on the Claude Messages API. The real one, which Claude calls to pause for a slow tool's result, is the entry with type `wait_20261101`:

```json
{ "type": "wait_20261101", "name": "wait" }
```

A custom tool doesn't count as this entry, and `tools` can't hold both. If you already define your own `wait`, give it another name.